Developers who used to get Claude reviews on later pushes after one comment on a GitHub pull request need a different command today. Until a July 2026 update, Code Review (Claude's managed review service) subscribed the pull request to push-triggered reviews when someone commented `@claude review`. That plain command only starts one review now. To get the subscription along with the review, post `@claude review always` instead.